**FAQ: latency percentiles for Claude API applications**

*What do p50, p90 and p99 mean?*
They select which requests a latency figure describes. p50 is the median, or typical request: half of requests are faster and half are slower. p90 concerns the slow requests, the slowest 1 in 10. p99 concerns the slowest 1 in 100.

*Nobody has told me which one to use. Where do I start?*
With the median, and without a numeric target. That is the default when optimizing a Claude application. Three things change it: a concern about slow outliers, a deadline, or a specific target that someone has named.

*My caller is another service with a timeout. Is the median still right?*
Usually not. For a machine caller with a deadline, the wait that usually matters is the whole call at a high percentile, compared with the deadline. The median describes only the middle request, so it leaves the slower half out of view.

*Why not always report p99, to be safe?*
Because it takes many tasks to measure reliably. The figure describes 1 request in 100, and a test set of a few dozen tasks yields a p99 that is only a hint.

*The team insists on p99, and I have 30 test tasks. What now?*
Keep p99 as the chosen measure and say plainly what 30 tasks can and can't show. The `/claude-api latency-optimize` workflow behaves the same way: it uses the user's choice of percentile and states the limits of the data beside the result.